**Is everything Claude writes delivered as a `text` block? I've always coded against that assumption.**

No, and an application on the Claude Messages API shouldn't depend on it. On some models, text that Claude writes before a tool call can come back as a `thinking` block. At the default `thinking.display` on those models, the block is empty, so there is nothing in it to show.

This applies to async tools as well. The wait tool, which Claude calls when it has nothing else to do or say until a slow result arrives, is a tool call like any other. A sentence written just ahead of `wait` can arrive as an empty `thinking` block. The topic "Progress updates between tool calls" on the Thinking docs page lists the models and the settings.